**Q: I just installed the Zoom plugin for Claude from Anthropic's knowledge-work-plugins repo. Does it have any help for Android Video SDK apps that misbehave, and what does it cover?**

It does. The partner-built Zoom plugin in the `anthropics/knowledge-work-plugins` repository includes a troubleshooting guide titled "Android Common Issues", stored at `partner-built/zoom-plugin/skills/video-sdk/android/troubleshooting/common-issues.md`. It addresses four problems with Zoom Video SDK apps on Android:

1. The token is invalid or joining a session fails.
2. Local video or audio does not start.
3. Remote tiles, the views of other participants, do not update.
4. The build runs into problems after an SDK upgrade.

Each of the four problems comes with two short checks to run.